**Q: Async tools sound handy. Can I mark Claude's web search or code execution tool as async? And is this still a beta on Bedrock?**

No on both counts. Async tools cover custom tools only, meaning the ones you define yourself, so Anthropic's server-side tools such as web search and code execution can't be async.

As for status, the feature isn't in beta anywhere. Async tools are generally available on the first-party Claude API, Claude Platform on AWS, Amazon Bedrock, Google Cloud Vertex AI and Microsoft Foundry. Platform support is separate from model support, so confirm that the Claude model you call is one that supports async tools before building on them.